A Python backend developer runs her coding assistant in the terminal panel built into her editor. Pressing the escape key there does not work, and she wants it back.

The troubleshooting guide in Anthropic's anthropics/claude-code-monitoring-guide repository has a fix for the ESC key not working with Claude Code in JetBrains IDEs, naming IntelliJ and PyCharm. The fix is to remove one terminal shortcut in the IDE's settings:

1. Go to Settings → Tools → Terminal.
2. Click "Configure terminal keybindings".
3. Remove the "Switch focus to Editor" shortcut.

The guide states that this fixes the ESC key not working. It lists these steps under "Commands Hanging or Freezing", after pressing `Ctrl+C` to cancel the current operation and, if Claude Code stays unresponsive, closing the terminal and restarting. Since she works in PyCharm, the steps apply to her editor.